**Deleting the original after a Claude project moves to the new version**

*My project is on the new beta version now, so the old one is just a leftover duplicate, right? I'd like to delete it and tidy up.*

Don't delete it. Keep the original Claude project even if you intend to work only in the new version (beta) from now on.

Deleting the original permanently deletes its chats, and those same chats disappear from the new project as well. The history you see in the new project isn't an independent copy that would outlast the deletion, so removing the old project would cost you those conversations in both places.